**Q: Is it true that nonprofits can use Kindora's funder-search tools from inside Claude?**

Yes. Kindora has an MCP (Model Context Protocol) connector that lets nonprofits access its prospecting tools directly within Claude, according to Anthropic's *The Founder's Playbook: Building an AI-Native Startup*. Kindora is an AI-powered platform built by a nonprofit executive, who used Claude Sonnet to create a tool for intelligently matching charities with funders. The playbook calls the tool desperately needed and says Kindora filters thousands of matches down to the few worth pursuing.